Years of habit make Jonas save a file whenever he finishes typing in it. While tweaking a change that Claude proposed to his deployment script, he nearly did it again.

In the Claude Code VS Code extension, a diff opens in the editor when Claude asks permission to edit a text file, as it does in the **Manual** permission mode. Jonas can adjust the edit in that diff, but he makes the decision in the chat panel. Clicking **Yes** applies the edit with his adjustments, and clicking **No** rejects it.

Until he clicks one of them, he should leave the diff open and unsaved. Saving the diff can accept the edit by accident. Closing it might lose his adjustments or reject the edit.